Surveyors dictate notes into a field app and stand waiting for the cleaned-up version. The app calls Claude Opus 5.5 on Google Cloud Vertex AI, and its developer read that this model has a quicker option.

That option is fast mode, and Claude Opus 5.5 does have it on some platforms, but not on Vertex AI. There, fast mode is limited to Claude Fable 5.2 and Claude Mythos 5.2. Claude Opus 5.6 joins them only if the Fast Mode docs page lists it for Vertex AI, and on any platform it has no fast mode unless that page lists it.

To stay on Vertex AI, the developer switches to Claude Fable 5.2 or Mythos 5.2. To keep Claude Opus 5.5, the first-party Claude API offers its fast mode at $8 / $40 with no beta flag.